Translators at a localization agency want Claude to consult the house glossary server. A developer typed the connector address from memory, with the subdomain `terms` and nothing after the hostname. The glossary's route is actually named `glossary`, and adding the connector fails.

Both halves of that URL are wrong for an MCP tunnel in Claude Enterprise.

The subdomain has to match a route in each install of the tunnel stack. On Docker Compose, the name must also appear under `servers` in `config/tunnel-client.yaml`. A request for an unknown name doesn't reach the proxy. There are two remedies for a mismatch: correct the URL or add the route. Here, changing `terms` to `glossary` is enough.

The URL also has to include the MCP server's path, such as `/mcp`, so the developer appends the path that the glossary server uses.